To continue only after Zoom Meeting SDK authentication succeeds, a Linux app checks the result passed to `onAuthenticationReturn` and runs its stored function pointer, `onAuthComplete`, when that result is `AUTHRET_SUCCESS`:

```cpp
void onAuthenticationReturn(AuthResult ret) override {
    if (ret == AUTHRET_SUCCESS && onAuthComplete) {
        onAuthComplete();
    }
}
```

The method belongs to the `IAuthServiceEvent` interface in `auth_service_interface.h`. `onLoginReturnWithReason`, `onLogout`, `onZoomIdentityExpired` and `onZoomAuthIdentityExpired` are overridden with nothing inside. The Zoom plugin's Linux reference (partner-built, anthropics/knowledge-work-plugins) names this class `AuthServiceEventListener`.